A developer at a small education software company is building a planning tool for teachers. She has seen that Anthropic makes teaching skills for its own product and wonders whether any of that work is shared with outside builders, and why.

Anthropic says that, through its Beneficial Deployments mission, it continues to publish teaching skills as public goods for the community of developers building for teachers. That community includes people in her position. The company places this within a larger picture: it describes Claude for Teachers, its offering for U.S. K-12 educators, schools and districts, as part of its broader efforts in education, which focus on supporting teachers and improving learning outcomes for students. Anthropic stated this on August 28, 2026.